**Q: My understanding is that if the 3-statement-model skill builds a standalone .xlsx instead of working in Excel, it uses openpyxl and has to run a recalculation script first. Is that right?**

Yes. For a standalone .xlsx file, the 3-statement-model skill in Anthropic's anthropics/financial-services repository directs Claude to use Python with openpyxl, write each derived cell as a formula string, and run `recalc.py` before delivering the file:

```python
ws["D15"] = "=D14*(1+Assumptions!$B$5)"
```

The other route, Office JS inside Excel, needs no separate recalculation because Excel computes natively. Only the tooling differs between the two. The skill states that its modeling principles apply identically in either environment, so rules such as formulas over hardcodes hold in both.